An engineer on a newsroom's fact-checking agent switched his sandbox image from Alpine to Debian, and the Docker build now stops at this line:

```dockerfile
RUN test -r /etc/terminfo/d/dumb
```

The line is doing its job: it halts the build when the file is missing. In a custom sandbox image for self-hosted Claude Managed Agents, `TERMINFO` must name the directory that holds `d/dumb`, the terminal description read by the worker's `bash`. On Alpine with `bash` installed, the directory is `/etc/terminfo`. On another base, such as Debian or Ubuntu, it is `/lib/terminfo` or `/usr/share/terminfo`, whichever holds `d/dumb`.

He checks his image, finds the file under `/lib/terminfo`, and writes that directory in both places, before any `USER` line:

```dockerfile
ENV INPUTRC=/etc/inputrc TERMINFO=/lib/terminfo HISTFILE=/dev/null
RUN test -r /lib/terminfo/d/dumb
```